**Turning a node's neighborhood into prompt text**

Before Claude can reason over a knowledge graph, the edges near the entity of interest have to become readable lines of the form `(source) --[predicate]--> (target)`. The Python notebook in the Claude Cookbook's knowledge graph guide walks outward in both directions, following outgoing edges with `G.successors(n)` and incoming edges with `G.predecessors(n)`, for two hops by default. Repeated lines are dropped with `set`, and the rest are sorted. The function that does this on the module-level graph `G` is `serialize_subgraph`.

```python
def serialize_subgraph(center: str, hops: int = 2) -> str:
    nodes = {center}
    frontier = {center}
    for _ in range(hops):
        nxt = set()
        for n in frontier:
            nxt |= set(G.successors(n)) | set(G.predecessors(n))
        frontier = nxt - nodes
        nodes |= frontier
    sub = G.subgraph(nodes)
    lines = [f"({s}) --[{d['predicate']}]--> ({t})" for s, t, d in sub.edges(data=True)]
    return "\n".join(sorted(set(lines)))

subgraph = serialize_subgraph("Apollo program", hops=2)
```